An IT developer at an architecture firm manages the firm's Claude Enterprise organization and its AWS KMS key. He is filling in a key policy that asks for a list of compartment IDs, and he isn't sure how many to collect or where to look.

In a customer-managed encryption key (CMEK) policy, compartment IDs name what is allowed to use the key. A Claude Enterprise organization has one compartment ID, and it is found in claude.ai. He opens **Organization settings**, goes to the Data and privacy page at https://claude.ai/admin-settings/data-privacy-controls, finds his key in the **Encryption keys** section, and copies the ID from it.

That single value goes into the `kms:EncryptionContext:anthropic:compartment_uuid` array of the policy's `AllowAnthropicCMEKCrypto` statement. Claude Console workspaces use a different location, the Data retention page, where a workspace is selected first.